**Q: Our CISO is tagged on two separate findings in a vendor review. When the commercial-legal stakeholder-summary skill tallies who needs an escalation, the CISO counts once, right?**

A: Right. The stakeholder-summary skill in the commercial-legal plugin of Anthropic's claude-for-legal repository de-duplicates escalation targets by approver name, so a reviewer named for two findings counts once. The tally happens before the summary is written. Claude is instructed to read the upstream review memo and look in two places for the people it says must weigh in: the routing or escalation block at the end of the review, and per-finding tags of the form "escalate to [X]". If the CISO appears in two such tags and the CFO in one, the count of named targets is two.